**Getting AADSTS50011 when signing in to the Microsoft 365 connector. The redirect URI looks fine to me. What's wrong?**

`AADSTS50011` is a redirect mismatch, and during setup of the remote Microsoft 365 connector for Claude Desktop on 3P it has two possible causes. Both are in the app registration you created in your Microsoft Entra tenant.

The first is a redirect URI that isn't exactly this value:

```text
http://127.0.0.1/callback
```

The second is easy to miss when the URI itself is correct: it was registered under *Web* rather than *Mobile and desktop applications*. Re-check the redirect URI in the app registration, compare it character by character, and confirm that it sits under *Mobile and desktop applications*. Correct whichever of the two is off.